**What happens if I flat-out ask Claude for a Canva version of one of my emails while using canva-creator?**

Claude is told to redirect the request. The canva-creator skill in Anthropic's small-business plugin anticipates a question like "can you make me a Canva version of the Jun 5 email?" and supplies this reply: "This skill keeps emails as text-only because the Canva email path produces placeholder graphics. If you want a Canva-designed email, build it directly in Canva and I can help you write the copy here." An explicit request from the owner therefore does not lift the text-only rule. The owner gets the reason, a suggestion to build the design in Canva itself, and an offer of help with the email's wording.